Creating a contract from an approved template, editing or downloading a document, building a report, and searching and analysing contracts are tasks that a user can complete while staying inside Claude. The connection that makes them available there is the MCP server from Juro, which the Claude marketplace lists under the title Juro contracts.